The file `skills/video-sdk/windows/references/windows-reference.md` is an API reference for the Zoom Video SDK for Windows. It ships with the Zoom plugin, which sits in the `partner-built` folder of Anthropic's knowledge-work-plugins repository on GitHub, and it cites https://marketplacefront.zoom.us/sdk/custom/windows/ as its origin. The document presents the SDK as an API hierarchy five levels deep. Readers are told to begin at the `IZoomVideoSDK` interface, the singleton entry point, and to move from object to object by following the return type of each method.

```
CreateZoomVideoSDKObj() → IZoomVideoSDK*
```